**Q: I assumed Anthropic's Google Vertex package was Node-only. We deploy to Cloudflare Workers and are trying out Bun, so is it ruled out for us?**

It isn't limited to Node.js, and both of your targets are supported. `@anthropic-ai/vertex-sdk`, the TypeScript/JavaScript library for calling Claude through Google Vertex AI, supports TypeScript 4.5 or later and these runtimes:

- Node.js 18 LTS or later, non-EOL versions (those that have not reached end of life)
- Deno v1.28.0 or higher
- Bun 1.0 or later
- Cloudflare Workers
- Vercel Edge Runtime
- Jest 28 or greater with the `"node"` environment
- Nitro v2.6 or greater

For your Bun trial, confirm that the version is at least 1.0. React Native and Jest's `"jsdom"` environment are not supported at this time.